The forced-reasoning ritual in one measured Claude prompt was tested by ablation: a cleaned opener without the ritual against the same opener with it. The two versions landed within 2% on cost and tied exactly on the held quality gate. The partial-credit diagnostic did move, however, so "tied" describes one metric only. The ritual was judged dead weight at the scale that the test could detect, and no further.